A `user.message` sent to the session is what continues work after a turn in self-hosted Claude Managed Agents ends with `tool_use_limit_reached_error`. You can have your client send it automatically, but doing so carries a cost risk: the session can then spend an unlimited amount unless you set a session budget. Set the budget whenever the client resumes on its own.